"We listed three backups, so why did only one model run?" asks the tester of a thriller-writing workshop app after a prompt came back declined.

Server-side fallback, the Claude API beta that retries refused requests through the `fallbacks` field, excludes some refusal categories entirely. A refusal in an excluded category never falls back, whichever form the field takes.

With a list, the API checks each refusal as it arrives. If the requested model refuses with an excluded category, that refusal is returned and no entry runs. If the first backup refuses that way, its refusal is returned and the remaining entries are never tried. Switching to `"default"` (available with `server-side-fallback-2026-07-01`) doesn't help, because under default routing the refusal also stands.

Adding more models won't change the outcome for these categories, so the workshop app keeps its code path for displaying a refusal to the writer.